`uv --directory <folder> run <file>` is the server command to use when a Model Context Protocol (MCP) client launches a Python MCP server that is a `uv` project. It makes the server run with its own dependencies. With the Python MCP tutorial client, the command goes after `uv run client.py`, as in this example for a weather server in the folder `./weather`:

```bash
uv run client.py uv --directory ./weather run weather.py
```